**Surely swapping tools between turns is an Opus-only perk?**

*We run Haiku and Sonnet models and wrote the feature off.*

It reaches well beyond Opus. Mid-conversation tool changes, the Claude API beta for adding and removing tools between turns while keeping the cached prefix, runs on:

- Claude Haiku 5.5
- Claude Sonnet 5.5 and 5.6
- Claude Opus 4.8, 5, 5.5 and 5.6
- Claude Fable 5, 5.1 and 5.2
- Claude Mythos 5, 5.1 and 5.2

Watch the Sonnet version: Claude Sonnet 5 is not supported, although 5.5 and 5.6 are. You also need a beta header, either `inline-tools-2026-09-15` or `mid-conversation-tool-changes-2026-07-01`. Bedrock Mantle and Vertex have only the latter.